**Q: How do I steer a Claude Code task from my phone while it runs on my workstation?**

Use Remote Control, which is best for steering in-progress work from another device. Set it up by running either of these on your machine:

```
claude remote-control
```

```
/remote-control
```

Claude keeps running on your machine, in the CLI, Desktop, or VS Code, and you start or drive the session from claude.ai/code or the Claude mobile app. The workstation has to stay on and the `claude` process has to keep running. Remote Control is available on Pro, Max, Ultra, Team, and Enterprise plans, and API keys are not supported. On Team and Enterprise, an Owner must first enable the Remote Control toggle in Claude Code admin settings.